`unsupported_region` is all the log shows after a developer at an event-ticketing company tries to tell Anthropic about a planned Google Cloud Storage bucket. The script had copied its location setting from the company's other buckets, which are dual-region.

Customer-owned storage in Enterprise Frontier Safeguards (beta) accepts only one supported region per bucket. In the Admin API request that registers an External Storage (Anthropic's record of the bucket), `provider_config.region` can't be a dual-region or a multi-region. The **Connect storage** dialog in the Claude Console lists the supported choices. When `error.details.error_code` is `unsupported_region`, the fix is to register with `us-east5` or another region from that list:

```json
{"type": "gcp", "project_number": "123456789012", "bucket_name": "acme-claude-retention", "region": "us-east5"}
```

Anthropic recommends `us-east5` because it reads and writes the bucket from there. A bucket in another region can affect network transfer costs.